Match reports for an amateur football league come from three different models: Claude Opus 5.5 writes the long season reviews, Claude Sonnet 5.6 drafts the weekly recaps, and Claude Haiku 5.5 produces one-line score alerts. The volunteer who maintains the code has started a bookmark folder, expecting to hunt down a separate end-of-support notice for each one.

A single bookmark does the job. The Model deprecations page in the Claude Platform docs covers every Claude model, listing lifecycle status and retirement commitments in one place. Its address is https://platform.claude.com/docs/en/about-claude/model-deprecations.

The volunteer can open that page and look up all three models in turn. The same address still applies if the league later moves its season reviews from Claude Opus 5.5, a legacy model, to Claude Opus 5.6.